Create Workspace, in the Claude Admin API, can attach a customer-owned Amazon S3 bucket at creation when given the settings an attach request uses. In Python:

```python
inference_data_privacy={
    "safeguards_storage": {
        "type": "external",
        "external_storage_id": "estrg_01SDCCSbTxrXDpWc1phhtcfK",
    },
    "human_review": {"type": "disabled"},
},
```

Java and PHP spell the name `inferenceDataPrivacy`; C# and Go use `InferenceDataPrivacy`. The new workspace uses Enterprise Frontier Safeguards (EFS, beta), even where the organization has Legacy Zero Data Retention. The attach still takes time to take effect. A `workspace_created_incomplete` response means the workspace exists, so don't resend.